**Getting Claude to act on a warning it hasn't seen**

A note above Noor's Claude Code input warns that a result in her research script may be off. She wants to ask Claude to fix the problem in the note.

The note is from the "You should know" mod (built in, off by default, v2.1.287 or later), and the main agent doesn't see it unless she sends it over. She types the digit beside **Learn more** into an empty prompt input, which opens a short explanation with three choices:

* **Understood** closes it and marks the topic as known.
* **Chat in main session** quotes the note into the prompt input, where she can add a question and send it to Claude.
* **Dismiss** closes it without marking the topic as known.

Noor picks **Chat in main session**, adds her request below the quoted note, and sends it.